**Q: A colleague told me Richpanel has thousands of brands as customers, even Kimberly-Clark. Is that true?**

That matches what Richpanel states. According to its Richpanel AI listing in the Claude marketplace, more than 3,000 brands run customer support on Richpanel, which describes itself as an AI-native helpdesk. The brands named are Ridge, Jones Road, Shinesty, Lashify, Lomi, Pela, Aeons and Kimberly-Clark. The listing adds that Richpanel customers together generate over $14 billion in revenue a year. That figure is the combined annual revenue of the customers, not Richpanel's own revenue, and both numbers are Richpanel's claims.